Scaffolding an Atlassian Forge app and then deploying it are tasks that one plugin in the Claude marketplace addresses directly. That coverage takes in `forge create`, along with templates and dev spaces. The plugin in question is Atlassian Forge Skills, a Forge app builder skill bundle that also includes Forge MCP configuration.